**Seeing `refusing to apply`**

A plan that ends with `This plan cannot be applied:` and a reason, followed by an exit with `refusing to apply`, is what `ant apply` (`ant` CLI 1.30.0 or later) produces when a Claude API resource changed outside the files that manage it. Someone may have edited, archived, or deleted it in the Claude Console, for instance. To make the files win, by overwriting the outside edit or creating a replacement resource, rerun with `--force`.